**Q: How do I set an encryption key for the US and drop the EU one, without touching other regions? This is for a user profile's Google data controls in the Claude API.**

Call the beta endpoint `POST /v1/user_profiles/{user_profile_id}/providers/google/data_controls` with `cmek`, the customer-managed encryption key control, set to type `enabled`. Its optional `external_key_ids` map is keyed by region code, such as `us` or `eu`. An External Key ID (`ekey_...`) sets that region's key, `null` removes it, and a region you omit keeps the key it has.

```json
{
  "cmek": {
    "type": "enabled",
    "external_key_ids": {
      "us": "ekey_01SDCCSbTxrXDpWc1phhtcfK",
      "eu": null
    }
  }
}
```

One limit applies: while the control is on, at least one region must still have a key.